A developer has been scheduling shifts for a bakery chain with a handful of Python scripts, and now wants one of them to ask Claude to draft the weekly staff notice. Her first attempt stops at line one with a missing-module error, because nothing for talking to Claude is installed in the project's environment.

The Claude API has a Python SDK, a library for calling the API from Python code. Its package is named `anthropic`, and it is installed with pip:

```bash
pip install anthropic
```

The import uses the same name as the package. After importing it, the script can construct a client, the object through which requests are sent:

```python
import anthropic

client = anthropic.Anthropic()
```

Built with no arguments, that client takes its credentials from the environment, for example from `ANTHROPIC_API_KEY`.